**Briefing: what the pane counts and attaches while agents work**

The code-modernization plugin for Claude Code starts many agents at once in some steps. Its live pane (early access, built on function hooks that are off by default) has two features that bear on such runs.

*Fleet view.* The pane counts each agent loop that makes a tool call. That includes a workflow's agents, which the engine does not list by name. It displays the number active, the number done, and the current work of the most recent ones.

*Shared failures.* To spot agents failing for one reason, the pane folds out paths, numbers and quoted values, and folds together a single cause that different commands word differently. It lists the failure alongside an example of what the failing calls targeted. Bare exit codes and malformed calls are not treated as causes. The transcript mentions a failure once it forms a pattern for the fleet's size, meaning three agents or one in twenty, and mentions it again if it spreads fivefold. The stated reasoning is that one cause across agents belongs in the playbook, not in each agent.

*X-ray reads.* When Claude reads a file under `legacy/<system>/` (a symlink is followed), model-only context comes along: callers, callees and data stores from the map, business flows, citing rules from `BUSINESS_RULES.md` (limited to the lines read for a windowed read), disputed rules, and transformation status.

*Uplifts.* In a same-stack uplift the note carries the module's baseline, its position in the working copy, and the catalog's deltas for the file. Whatever fails on the source runtime is part of the oracle and is reproduced rather than fixed.